Both failure and success can close calls out from under a developer on one kind of thread in Claude Managed Agents (beta, async tools). Any stop apart from the budget fails the thread and takes its scripts and open calls with it, waiting calls included. The server's acceptance of the thread's result likewise ends scripts and closes their calls. Replying to such a call after archiving can bring a 400. These two rules come on top of the subagent thread rules and belong to a workflow run's thread.